# Glossary for sandbox containment in self-hosted Claude Managed Agents

**Self-hosted access.** Running Claude Managed Agents on your own server is available on request through your Anthropic account team. If your Claude Console organization already has access, sign in to the Claude Console and switch to that organization.

**Administrator's credential.** Stopping a sandbox by hand takes this credential and a terminal, prepared the same way as for pausing an agent.

**The session's own agent.** This is the agent to pause before you stop anything, and it can be a coordinator. If it stays unpaused, a new sandbox can repeat the tool call.

**Dispatcher.** On Kubernetes, the dispatcher starts sandboxes. It also deletes a session's sandbox minutes after the session ends, which is why a later lookup returns nothing.

**`Terminating` pod.** A pod in this state is not necessarily idle. Its code can continue for as long as 6 minutes on a `Ready` node, and without a time limit on a node that isn't `Ready`.

**`fetch` container.** Its logs name the session that a pod belongs to:

```bash
kubectl -n cma logs cma-sandbox-x7k2p -c fetch | grep "assigned session"
```

When the output is empty, add `--previous` after `fetch`. A pod that still shows no ID should be treated as your session's.

**Work item.** This is the session's entry in its environment's queue. An administrator's force-stop ends the worker's token for that session. With the Python SDK:

```python
client = Anthropic()

work = client.beta.environments.work.stop(
    "sesn_local_011CZkZAtmR3yMPDzynEDxu7",
    environment_id="env_local_01595EKxaaTTGwwY3kyXdtbs",
    force=True,
)
print(work.state)
```

The printed state should be `stopped`. A session that has been deleted gets a `404` error.